**Q: New here and a bit lost. I want to call Claude from my own code. Which kind of account is meant for that, the one with my Pro plan or something else?**

You need a Claude Console account. That is the account used to access the Claude API. It is a different thing from a Claude account, which is the kind that comes on a free, Pro, Max, Team, or Enterprise plan, so your Pro plan belongs to that other category. You don't have to choose between them: one person can keep a Claude account and a Console account, both under a single email address, and each one operates independently.